When a security tool finds a recommended control that needs a human statement on record, it has to hand the job to a person. Only someone permitted to attest can record that statement, called an attestation, and the place to do it is the Security posture page in claude.ai. The tool can read attestations, but programmatic creation is not offered by the Compliance API.